**Viewing a file beside the conversation in Claude Code**

The beside-the-conversation file view is part of fullscreen rendering, a research-preview mode of the Claude Code CLI that draws on the terminal's alternate screen buffer and supports the mouse. Click an underlined file path in Claude's reply, or a file link in a tool call, and that file from your working directory appears next to the conversation. The feature needs a git repository, a terminal at least 110 columns wide, and Claude Code v2.1.335 or later. The VS Code integrated terminal is excluded even when it is wide enough.